**Q: I assume `differentiation.json` in the k12-lesson-differentiation skill is basically the layout file that controls how the worksheets look. Right?**

That has it backwards. In Anthropic's k12-lesson-differentiation skill, `differentiation.json` fixes what each document carries, not how a page looks. Claude is told to write one complete file as the common baseline for the whole set, meaning the teacher plan and the three tier documents for students below, at and above grade level. Every output path makes its documents from that same file, whether Claude is following `rendering/claude-artifact.md` or `rendering/docx.md`. The content of the set is therefore settled in one place before any document is made.